Opus 5.5 is the setting to choose in the model picker before asking Claude Cowork to turn a textbook page into a slide deck and handouts at several reading levels. With file creation, Claude's ability to output actual files, the results arrive as real documents: the deck is a .pptx file and the reading handouts are .docx files.